Two kinds of upload reach a book club app's discussion-question generator: single chapters of around 8,000 tokens and whole novels of around 200,000 tokens. The developer assumed a novel would cost 25 times as much to send as a chapter, since it is 25 times as long.

Claude Haiku 5.5 has two input prices, and prompt length decides which one applies. Prompts up to 100,000 tokens cost $0.10 per million tokens. Prompts over 100,000 tokens cost $0.50 per million tokens.

The chapter falls in the lower tier, so 8,000 tokens at $0.10 per million is $0.0008. The novel falls in the upper tier, where 200,000 tokens at $0.50 per million is $0.10. That makes the novel 125 times the chapter's input cost. The advertised "From $0.10" is the lower tier's price, and output tokens are priced separately.